A helper function in a pottery marketplace's deployment code builds the AWS name of each Claude workspace for an encryption key's allow list. Its author put the compartment ID at the end of the string, since that was the value he had copied earlier, and a teammate flagged the line.

The teammate is right. A full workspace ARN on Claude Platform on AWS looks like this:

```text
arn:aws:aws-external-anthropic:<REGION>:<AWS_ACCOUNT_ID>:workspace/<WORKSPACE_ID>
```

The final part, `<WORKSPACE_ID>`, is the workspace ID, recognizable by its `wrkspc_` prefix. The compartment ID does not go there.

In a key policy for customer-managed encryption keys (CMEK), the two identifiers have separate places. Full workspace ARNs go in `aws:SourceArn` when the key is restricted to listed workspaces for every call. Compartment IDs go in the `StringEquals` entry under `kms:EncryptionContext:anthropic:compartment_uuid`. The fix is to pass the `wrkspc_` value to the function.